**Q: Is there a way to ask an MCP server what it can do before I start making real calls?**

Yes. In the Model Context Protocol (MCP) specification version 2026-07-28, the method for this is `server/discover`. A client sends it ahead of any other request and learns three things from the reply: which protocol versions the server supports, which capabilities it offers (tools, resources, prompts and so on), and the server's identity, meaning the name and version of its software. Every server that follows this version of the specification must implement the method, so a client can use it as its first message. The reported identity comes from the server itself and is unverified, so keep it to display, logging and debugging.